**Step-by-step trace: where context goes in a parallel research run**

Anthropic's article "Building multi-agent systems: When and how to use them" (January 23, 2026) includes an async Python function, `research_topic`, that spreads one question over several context windows. A context window is the finite amount of material a model holds while it works.

**Step 1: decomposition.** The lead agent turns the query into facets, meaning independent parts of the question.

```python
facets = await lead_agent.decompose_query(query)
```

**Step 2: fan-out.** One subagent is created per facet, and all of them run concurrently.

```python
tasks = [
    research_subagent(facet)
    for facet in facets
]
results = await asyncio.gather(*tasks)
```

**Step 3: isolated research.** Each `research_subagent` has a context window of its own. It uses the `AsyncAnthropic` client and returns only the extracted findings.

```python
response = await client.messages.create(
    model="claude-sonnet-5-5",
    max_tokens=4096,
    messages=messages,
    tools=[web_search, read_document]
)
return extract_findings(response)
```

**Step 4: synthesis.** The lead agent combines what the subagents returned.

```python
return await lead_agent.synthesize(results)
```

Two of Anthropic's signals for outgrowing a single agent bear on this design. One is work that decomposes naturally into independent pieces. Research across multiple sources is a named example, as are tests for multiple components, and Anthropic says parallel subagents can bring substantial speedups there.

The other is context pressure, which may be the bottleneck when an agent routinely consumes large amounts of context and its performance is degrading. Anthropic qualifies this signal by noting that recent context management advances such as compaction are reducing the limitation, allowing a single agent to maintain effective memory over much longer horizons.